Players of a correspondence-style chess coach sometimes move within seconds and sometimes think over a position through lunch. The developer has the server hold each game's discussion and needs to know how long a pause it survives.

A message thread, the beta Messages API feature behind this (the `thread` field, with header `message-threads-2026-08-12` on every request), is best-effort. It expires 5 minutes after its last request, and each response that the API stores restarts those 5 minutes. The API deletes the thread no more than 1 hour after its last use.

Fast games therefore tend to keep a thread alive, while a lunch break outlasts it. Continuing an expired thread returns a 404 with `error.details.error_code: "thread_not_found"`. The coach then sends the full conversation from its own copy, with `system` and `tools`, in a new create request (`"thread": {"type": "create"}`).